A data analyst named Oyelaran wrote a Claude Code skill for monthly reports and declared a hook in its frontmatter, the metadata block at the top of `SKILL.md`. In a fresh session he ran `/hooks`, which lists active hook configurations, saw nothing from the skill, and began restarting Claude Code over and over.

Restarting doesn't help here. A hook declared in a skill's frontmatter stays out of the `/hooks` list until the skill has been invoked in the current session, whether by the user or by Claude. Oyelaran should invoke the report skill himself, or ask Claude to use it, and then run `/hooks` a second time.

Should the hook remain missing after that, something else is wrong. Two candidates to check are frontmatter that failed to parse and the limits that Claude Code places on hooks defined in skills.